Roberto manages workstations on a network where outbound connections may only reach the company's LLM gateway, the proxy between Claude Code and the model provider. He wants Claude Code to stop making background calls that the firewall rejects anyway.

He sets `CLAUDE_CODE_DISABLE_NONESSENTIAL_TRAFFIC=1` alongside the gateway variables, in the same shell exports or settings-file `env` block. In Bash or Zsh:

```bash
export CLAUDE_CODE_DISABLE_NONESSENTIAL_TRAFFIC=1
```

In PowerShell:

```powershell
$env:CLAUDE_CODE_DISABLE_NONESSENTIAL_TRAFFIC = "1"
```

This turns off nonessential background traffic such as version checks, telemetry, and release notes. It has two side effects. Auto-updates are disabled, so Roberto plans another update path, such as a package manager or managed distribution. The fast mode availability check is also suppressed, so on the Anthropic API `/fast` may report that fast mode is unavailable. The guidance on using fast mode behind proxies and LLM gateways covers restoring it.